**Which Claude Code sessions survive closing the terminal?**

Closing a terminal ends a Claude Code session that you started there with plain `claude`, unless you sent that session to the background first. Sessions that appear as rows in agent view (`claude agents`, in research preview) keep running without a terminal. Claude Code calls these background sessions, and attaching to one to work in its full conversation doesn't change that classification.